`content_block_delta` is the Claude API stream event that delivers a piece of a content block. When a request asks for summarized thinking, its `delta` can be a `thinking_delta`, whose content is in `delta.thinking`, or a `text_delta`, whose content is in `delta.text`. The `delta.type` field says which one arrived. In the Python SDK, where `stream` is opened with `client.messages.stream(...)`:

```python
for event in stream:
    if event.type == "content_block_delta":
        delta = event.delta
        match delta.type:
            case "thinking_delta":
                print(delta.thinking, end="", flush=True)
            case "text_delta":
                print(delta.text, end="", flush=True)
```